A hotel concierge bot on `claude-sonnet-5-6` gained a spa-booking tool through a mid-conversation system message. Its backend saves each summary to a database table with fixed columns and rebuilds it on the next call. Since the summary, guests can't book treatments, and every request succeeds.

The rebuilt compaction block has probably lost its `tool_changes` field. In compaction on the Claude API (beta, header `compact-2026-09-04`), a compaction request sent with the `inline-tools-2026-09-15` beta header returns a block that records summarized tool changes in that field. The API applies the recorded changes on each request that includes the block. When the field is missing, the API accepts the block and applies nothing.

The backend should store and return the block unmodified, with `inline-tools-2026-09-15` on every request including it. For conversations already affected, it states the tool change again in a `role: "system"` message directly after the next `user` message.